**We run Claude Code with OpenTelemetry tracing turned on. Can we use Code Mode in those sessions, and what would show up in the traces?**

You can, as of Claude Code 2.1.333. That release changed Code Mode, in which code makes tool calls, to be available in sessions that have OpenTelemetry tracing on. As for the traces, each tool call that Code Mode's code makes now gets its own spans, spans being the units of work that a trace records. When the code calls several tools, each of those calls appears with spans of its own. You don't have to switch tracing off to have Code Mode in the session.